Delight.ai runs Claude through two peer routes: Amazon Bedrock and the direct Anthropic API. An internal proxy picks between them for each request based on real-time latency, error rates, and capacity, so the path responding faster and cleaner gets the request. Clara Park of Sendbird's AI/ML team said rate limit errors are critical for the company. Customers buy an AI agent specifically because they want 24/7 support, and she called any gap there a product failure.